To see from Terraform how a Slack channel is configured for Claude Tag, a configuration can ask one of two questions: what does this channel store, or what applies in it? Anthropic's Terraform provider, beta pre-release software installed from `anthropics/anthropic`, answers both through a single data source. The `include_inherited` argument selects the settings that apply rather than the stored ones, and the data source is named `anthropic_beta_claude_tag_slack_channel`.

```hcl
data "anthropic_beta_claude_tag_slack_channel" "applied" {
  id                = var.channel_id
  include_inherited = true
}
```